Priya maintains the scheduling backend for a tutoring company, and she has settled on a server framework for its Zoom integration. She wants Claude to have reference material at hand while she writes the login handling and the code that listens for Zoom events.

The Zoom plugin covers this. It is a partner-built Claude plugin in Anthropic's GitHub repository anthropics/knowledge-work-plugins, under `partner-built/zoom-plugin`. It includes a skill called `rivet-sdk`, a reference skill for the Zoom Rivet SDK, Zoom's JavaScript and TypeScript server framework. The skill is meant for use after a conversation has been routed to a Rivet-based server workflow. It applies when implementing auth handling, webhook consumers, API wrappers, multi-module composition or Lambda receiver patterns. Priya's two tasks, auth handling and a webhook consumer, are both on that list.